Nine moments can set off a plugin hook: a session beginning (`SessionStart`) or ending (`SessionEnd`), the user sending a message (`UserPromptSubmit`), the points before a tool call runs (`PreToolUse`) and after it completes (`PostToolUse`), the point before context compaction (`PreCompact`), a notification firing (`Notification`), a subagent finishing (`SubagentStop`), and Claude finishing a response (`Stop`). A plugin declares its hooks in JSON at `hooks/hooks.json`. Anthropic lists these events in the create-cowork-plugin component schemas in the anthropics/knowledge-work-plugins repository.